After publishing a lesson-planning helper, a developer at an education company hits two puzzles. She found no request field for the helper's title, and her script, which expects a safety verdict immediately, printed nothing useful.

Both are normal for `POST /v1/organizations/plugins` in the Plugins API (Claude Enterprise organizations only). The new plugin takes its `name`, `display_name`, `description`, and `manifest_version` from the uploaded files, so the title is set in the manifest, `.claude-plugin/plugin.json`.

As for the verdict, content scanning checks a version's files and reports an assessment such as `pass`, `warn`, or `fail`. When scanning is on, it runs asynchronously, and the create response shows the scan still running:

```json
"content_scan": { "status": "processing", "assessment": null, "reason": null }
```

Her script should read the plugin again later with `GET /v1/organizations/plugins/{plugin_id}` to see the result.